`claude plugin configure --values-stdin` in Claude Code (v2.1.285 or later) checks each incoming value against the type declared for that plugin option. On success it prints `Configuration saved. Restart Claude Code to apply it.` Two kinds of input are refused: a key that the plugin's manifest doesn't declare, and a value that fails validation. In either case the command saves nothing, prints `Failed to save configuration:` followed by the reason, and exits `1`.